The workflow side is done for a houseplant-care reminder app: its GitHub Actions job fetches GitHub's identity token and sets the federation variables. The developer has blocked out an afternoon for the Python login code and will not need it.

Under Workload Identity Federation (WIF), which swaps that GitHub token for an Anthropic access token, the Python SDK handles the exchange. After `pip install anthropic`, the script holds no API key and no token logic:

```python
import anthropic

client = anthropic.Anthropic()

message = client.messages.create(
    model="claude-opus-5-6",
    max_tokens=1024,
    messages=[{"role": "user", "content": "Hello, Claude"}],
)
print(next(block.text for block in message.content if block.type == "text"))
```

Created without credentials, the client reads five variables from the job environment: `ANTHROPIC_FEDERATION_RULE_ID`, `ANTHROPIC_ORGANIZATION_ID`, `ANTHROPIC_SERVICE_ACCOUNT_ID`, `ANTHROPIC_WORKSPACE_ID` and `ANTHROPIC_IDENTITY_TOKEN_FILE`. The last one names the file where an earlier step wrote GitHub's token. The client exchanges that token on the first request to `claude-opus-5-6`.